At an architecture studio, Noor keeps a sticky note listing the steps she spells out for Claude whenever she prepares a project brief using the studio's MCP (Model Context Protocol) server. New hires never get the wording or the order quite right.

An MCP prompt can capture that routine. Prompts are reusable sets of user and assistant messages defined on the server, and they act as pre-built workflows that combine the server's tools and resources to accomplish a specific task. The studio's developer defines a prompt function on the server, and its parameters become variables filled in per request. In the example client from the Claude Academy course on Claude with Google Cloud's Vertex AI, such a prompt shows up as a slash command, the complete prompt is sent to Claude, and Claude executes the tool calls the request needs.